"Can't we just tell it to ignore the old reasoning?" asks a developer whose bicycle-repair helper on Claude Fable 5.1 keeps returning 400 errors. The helper adds a reminder to each turn and strips it out on the next.

The Claude API has such a setting, `drop_block`, which discards a replayed `thinking` block that no longer matches its conversation. It is never on unless the developer chooses it. On models with preserved thinking, Claude Fable 5.1 among them, a block is tied to the system prompt, tools and messages that preceded it, and `drop_block` leaves the offending edit in place. The 400s stop, yet the reasoning after the edit point vanishes without notice. Claude Fable 5.1 then re-creates what it can no longer read, which can increase output tokens.

The real repair is one-time: stop stripping the reminder, so that earlier turns stay as they were sent.